**Q: The regulatory-legal `comments` skill wants attorney review before we file, but we don't have a lawyer and we're outside the US. I assume its suggestion only covers American state bars?**

No, it covers several jurisdictions. The `comments` skill in Anthropic's claude-for-legal repository tells non-lawyers who need to find a lawyer that their professional regulator's referral service is the fastest starting point, and it names these:

- **US:** the state bar.
- **England & Wales:** the SRA or the Bar Standards Board.
- **Scotland, Northern Ireland, Ireland, Canada or Australia:** the Law Society.
- **Elsewhere:** your jurisdiction's equivalent.

This pointer comes with the skill's warning that submitting a comment or response to a regulator has legal consequences.